Many meeting features in the Zoom Windows Meeting SDK are one step from the meeting service and are listed for all platforms, with no helpers beneath them. Per the Zoom plugin's singleton hierarchy guide (Anthropic's knowledge-work-plugins repository), chat uses `IMeetingChatController`, sharing `IMeetingShareController`, audio `IMeetingAudioController`, recording `IMeetingRecordingController` and raw archiving `IMeetingRawArchivingController`. Participants, the waiting room and webinars use `IMeetingParticipantsController`, `IMeetingWaitingRoomController` and `IMeetingWebinarController`. Reminders, encryption status and meeting configuration use `IMeetingReminderController`, `IMeetingEncryptionController` and `IMeetingConfiguration`, and the utility `IListFactory` creates SDK list objects. The parent of all these leaf interfaces is `IMeetingService`.